Between the Owner creating a replacement MCP tunnel in Claude Enterprise and the engineer installing it, kept Helm values still describe the compromised tunnel. Fix them in that window. The new ID goes in `tunnel.id`, the new domain in `tunnel.domain`, and the Secret for the new connect token in `tunnel.connectTokenSecret`. Keeping values isn't an option if the old banner read "This is a beta tunnel"; that case starts from a new `values.yaml`.